**How can I tell whether we count as "Claude Platform on AWS" for key setup?**

*I inherited this account and honestly don't know how it was set up. I need to configure our own KMS key and want the right instructions and the right permissions.*

Open the Claude Console and look at the sidebar. If it shows **Account managed by AWS**, follow the Claude Platform on AWS setup for customer-managed encryption keys (CMEK), the feature that lets Anthropic encrypt certain data at rest with a key you hold.

Your key will be in AWS KMS, but the general AWS KMS instructions aren't the ones for you. Those serve Claude Platform and Claude Enterprise, while Claude Platform on AWS has a separate setup. For permissions, Claude Platform on AWS requires the Admin role.